**`stats` and `usage` on an Amazon Bedrock session**

`stats` holds timing statistics and `usage` holds cumulative token usage for a Managed Agents session (beta) on Amazon Bedrock. Both are fields of the session object. Anthropic's example Create Session response shows token counts, cache figures, a list cost and server tool counts inside `usage`:

```json
"stats": {"active_seconds": 0, "duration_seconds": 0},
"usage": {
  "active_seconds": 0,
  "cache_creation": {"ephemeral_1h_input_tokens": 0, "ephemeral_5m_input_tokens": 0},
  "cache_read_input_tokens": 0,
  "input_tokens": 0,
  "list_cost": {"amount": "2500", "currency": "USD"},
  "output_tokens": 0,
  "server_tool_use": {"web_fetch_requests": 0, "web_search_requests": 3}
}
```